**I found a way to get Claude to ignore its safety rules. Who at Anthropic do I tell?**

Send it to Anthropic's Model Safety Disclosure Program. The program is hosted on HackerOne, and it is where Anthropic asks people to report any model safety issue they come across in Claude. Getting Claude to ignore its safety rules is a jailbreak, which is one of the issue types the program takes, along with prompt injections and harmful outputs.

Read the program policy first so that you know its scope, the reporting guidelines and what your report should contain. Be aware that the Model Safety Disclosure Program is not a bug bounty, so a report does not earn a monetary reward.